**How Claude Code Runs Hooks**

A hook is an event-driven automation script that Claude Code executes in response to events such as a tool call. The hook-development skill, part of the plugin-dev plugin in the GitHub repository anthropics/claude-plugins-official, describes when hooks load, how they execute and how long they may run.

Loading happens at the start of a session. The skill states that hooks cannot be hot-swapped: an edit to `hooks/hooks.json` leaves the current session unchanged, newly added hook scripts are not recognized, and changed commands or prompts do not update. Claude Code has to be restarted first.

Execution is parallel. Every matching hook runs at the same time as the others, as with the three hooks below, which all match the Write tool:

```json
{
  "PreToolUse": [
    {
      "matcher": "Write",
      "hooks": [
        {"type": "command", "command": "check1.sh"},
        {"type": "command", "command": "check2.sh"},
        {"type": "prompt", "prompt": "Validate..."}
      ]
    }
  ]
}
```

Here `check2.sh` cannot see what `check1.sh` produced, and the order among the three is non-deterministic. The skill therefore tells authors to design each hook to work independently.

Time limits depend on the hook type. A command hook, which executes a bash command, has a default timeout of 60 seconds. A prompt hook, which uses LLM-driven decision making, defaults to 30 seconds. The `timeout` field lets a hook set a different limit.

For performance, the skill makes four recommendations. Quick deterministic checks belong in command hooks, complex reasoning belongs in prompt hooks, validation results can be cached in temp files, and I/O should be kept to a minimum in hot paths.